Questions such as "what isn't tested?" or "where are our coverage gaps?" have a dedicated component in Quality Supervisor, a Claude marketplace plugin for Qase. That component looks at a Qase project and locates the places where test coverage is thin, including untested areas and whatever is missing tests. In the plugin's listing it appears as `analyzing-test-coverage`.